**Q: We've built a product on Claude and would like to sell it through the Claude Marketplace rather than shop there. Am I right that we need to apply as a partner?**

Yes. Anyone looking to sell on the Claude Marketplace applies as a partner, which is a different path from the one buyers take. Buyers are organizations with an existing Anthropic spend commitment, and they begin by talking to their Anthropic account team about applying some of that commitment toward Claude-powered partner solutions. Sellers supply those solutions. The Marketplace features Claude-powered tools for enterprise customers, so if your aim is to offer a tool there instead of purchasing one, the partner application is your starting point.